**Briefing for a new teammate: when to reach for Agent Skills**

You will see Agent Skills in our Claude API requests. Each one is an organized folder of instructions, scripts and resources, listed in the `container` parameter of a Messages API call that includes the code execution tool.

At the organizational level, Skills apply brand formatting to documents, shape notes and reports around company templates, and carry out analytical procedures specific to a company. For personal work, people build them for custom document templates, specialized data pipelines, and conventions for code generation or deployment.

A task that spans several of these needs can list several Skills, which compose into one workflow. A request accepts no more than 20. A financial model, for instance, can draw on Anthropic's Excel Skill and on an uploaded Skill for discounted cash flow (DCF) analysis. In Python, the relevant arguments are:

```python
dcf_skill_id = "skill_01AbCdEfGhIjKlMnOpQrStUv"

container = {
    "skills": [
        {"type": "anthropic", "skill_id": "xlsx", "version": "latest"},
        {"type": "custom", "skill_id": dcf_skill_id, "version": "latest"},
    ]
}
tools = [{"type": "code_execution_20250825", "name": "code_execution"}]
```

Pass both to `client.messages.create`. On a supported model such as `claude-opus-5-6`, Claude starts with only metadata for each Skill, meaning its name and description, delivered in the system prompt. It then brings in a Skill on its own when the request makes that Skill relevant, and it loads the full instructions only at the point of need. Avoid listing Skills that the task will not use, because doing so impacts performance.